**Glossary: terms that govern how many tools Claude calls per response**

*Parallel tool use.* A Claude API response whose `stop_reason` is `tool_use` can hold several `tool_use` blocks, each one a request to run a tool. This behavior is on by default and stays on until a request switches it off.

*`tool_choice`.* The request object that sets how Claude may use tools. It has a type, and the type is `auto` by default. The switch for parallel calls lives inside this object.

*`disable_parallel_tool_use`.* A boolean that turns parallel calls off when it is `true`. It is a member of `tool_choice` and is not a top-level request parameter, so it does not sit beside `model` or `max_tokens`:

```json
{
  "tool_choice": {"type": "auto", "disable_parallel_tool_use": true}
}
```

*At most one call.* The result of pairing the flag with type `auto`. One call per response is the ceiling, and there is no floor: Claude can skip the tools and answer in plain text.

*Exactly one call.* The result of pairing the flag with type `any` or type `tool`. A single tool is called, no more and no fewer.

*Forced tool use.* The model capability that `any` and `tool` depend on. A model that lacks it answers a request carrying either type with a 400 error.

*SDK spelling.* The flag's name follows each language's SDK:

| SDK language | Name |
|---|---|
| Python | `disable_parallel_tool_use` |
| Java, PHP | `disableParallelToolUse` |
| C#, Go | `DisableParallelToolUse` |